**The `OpenTelemetry::SDK.configure` block comes before the first traced Claude call**

`OpenTelemetry::SDK.configure do |config| ... end` is where a Ruby program registers the OpenTelemetry tracer provider used with the Anthropic SDK. It has a timing rule: registration must take place ahead of the first SDK call that should be traced. This version prints each span to the console and creates the client afterward.

```ruby
OpenTelemetry::SDK.configure do |config|
  config.add_span_processor(
    OpenTelemetry::SDK::Trace::Export::SimpleSpanProcessor.new(
      OpenTelemetry::SDK::Trace::Export::ConsoleSpanExporter.new
    )
  )
end

client = Anthropic::Client.new
```